**No prompt for a domain you never allowed**

Claude Code sometimes fetches a page through WebFetch without asking, even though you wrote no allow rule for the site. Either the session is in `auto` or `bypassPermissions` mode, or the site belongs to a list shipped with Claude Code. Placing a `WebFetch(domain:...)` rule for the domain in `ask` makes the prompt appear regardless. Bash commands in the sandbox don't get the benefit of that shipped list, which is the built-in set of preapproved documentation domains.